**Statelessness in the Model Context Protocol**

Statelessness is a defining property of the Model Context Protocol (MCP) in specification 2026-07-28. It means that all the information needed to process a request is contained in the request itself. An MCP server handles every request independently and should infer no state from the requests that came before it. The rule has no exception for shared transports: it applies even when the earlier requests arrived on the same connection or the same stream as the current one.